Noor has registered her tools and chat widget and now needs to serve them over HTTP. A colleague wants a version that reads files from his own machine.

The scaffold in the `build-mcp-app` skill (`mcp-server-dev` plugin) serves an MCP app, an MCP server with interactive widgets, through an Express `POST /mcp` route. Each request gets a new `StreamableHTTPServerTransport`, which closes when the response closes. Here `server` is her `McpServer`.

```typescript
const app = express();
app.use(express.json());
app.post("/mcp", async (req, res) => {
  const transport = new StreamableHTTPServerTransport({ sessionIdGenerator: undefined });
  res.on("close", () => transport.close());
  await server.connect(transport);
  await transport.handleRequest(req, res, req.body);
});
app.listen(process.env.PORT ?? 3000);
```

The server listens on `PORT` if set, otherwise 3000. Her colleague's case is a local-only widget app, one that drives a desktop app or reads local files. He swaps the transport to `StdioServerTransport` and packages the app via the `build-mcpb` skill.